An analyst at a ferry operator explored the timetable agent's run history in a Python notebook, then handed the calls to a front-end colleague who writes TypeScript. Nearly every line carried over unchanged, but the one that fetches past runs does not work.

In Claude Managed Agents (beta), the Python and TypeScript SDKs share the same method names under `client.beta.*`, which is why `agents.list` and `sessions.retrieve` needed no edits. The deployment runs resource is spelled differently in the two languages:

```
Python:      client.beta.deployment_runs.list
             client.beta.deployment_runs.retrieve
TypeScript:  client.beta.deploymentRuns.list
             client.beta.deploymentRuns.retrieve
```

Deployment runs are read-only, with just `list` and `retrieve` in either language. The `run` method belongs to the deployments resource, as `client.beta.deployments.run`. Both SDKs add the `managed-agents-2026-04-01` beta header to these calls.